**The TRES MCP `introspect` calls for settings**

`introspect` is the TRES MCP tool for schema discovery. The `tres-settings-management` skill in the TRES Finance plugin for Claude Code lists four calls to it:

```
introspect("OrganizationSettingsObjectType")
introspect("setOrganizationSettings")
introspect("PlatformSettingsObjectType")
introspect("setPlatformSettings")
```

In order, these list all readable org settings, all writable org settings with descriptions, all readable platform settings, and all writable platform settings with descriptions.